**Inspecting Lovable projects and handling messages from Claude**

Inspecting a Lovable project is served by four tools named for diffs, files and edits: `get_diff` for a diff, `list_files` and `read_file` for files, and `list_edits` for edits. Messages have a pair of their own, `send_message` for sending and `get_message` for getting one. Both groups come with the Lovable MCP Server, the connector for building and deploying Lovable apps that the Claude marketplace lists under the name Lovable.